**Reps and intervals in eval results**

Reps are repeated trials of the same eval cases. A runner that evaluates models, prompts or configurations on the Claude API must support them, and the numbers it reports must carry intervals. A single rep gives only a point estimate with no error bar. Several reps expose the run-to-run spread, which sets the bar for interpretation: differences smaller than that spread are not meaningful.